To report a missing resource, a Model Context Protocol (MCP) server on version 2026-07-28 uses `-32602`. The code that served this purpose through 2025-11-25 is off limits for it to send, although clients SHOULD keep accepting it from servers on earlier versions; that code is `-32002`. The "URL elicitation required" error, defined only in 2025-11-25, also MUST NOT be emitted by 2026-07-28 implementations; its number is `-32042`. Both numbers stay reserved and will not be given new meanings.